**Code review: returning a tool result in a Claude support chatbot**

A developer adapting Anthropic's customer support chatbot (Anthropic Python SDK, model `claude-opus-5-6`) submits this code for the step after a client-side tool has run. `messages` is the conversation history, `result` is the tool's output, and `self.generate_message` wraps `messages.create`.

```python
messages.append({"role": "user", "content": f"{result}"})
follow_up = self.generate_message(messages=messages, max_tokens=2048)
return follow_up.content[0].text
```

The review raises four points. Claude's own turn is missing: its full content, including the `tool_use` block that requested the tool, goes into the history as an assistant message before the result. The result is also bare text, whereas it belongs in a `tool_result` block whose `tool_use_id` equals the `id` of that `tool_use` block. Third, `generate_message` catches exceptions and hands back `{"error": str(e)}`, so the follow-up call needs the same `"error"` check as the initial one. Finally, the draft assumes the text is at index 0 and never records the reply.

```python
tool_use = response_message.content[-1]
messages.append({"role": "assistant", "content": response_message.content})
messages.append(
    {
        "role": "user",
        "content": [
            {"type": "tool_result", "tool_use_id": tool_use.id, "content": f"{result}"}
        ],
    }
)

follow_up = self.generate_message(messages=messages, max_tokens=2048)
if "error" in follow_up:
    return f"An error occurred: {follow_up['error']}"

response_text = next(
    (block.text for block in follow_up.content if block.type == "text"), None
)
if response_text is None:
    raise Exception("An error occurred: Unexpected response type")
messages.append({"role": "assistant", "content": response_text})
return response_text
```

The revision searches for the first block of type `text` and raises an exception when none exists. Its second request reuses the model, system prompt and tool list of the first, differing in the longer history, and the reply is appended as an assistant message before it is returned.